During a sync of Slack channel settings from a repository, the beta Claude Tag API for Claude Enterprise may refuse the environment because of a restricted runner pool, one limited to some members. Rejecting one setting means none are stored, so send the remaining settings again and tell an organization owner about the mismatch. The refusal to watch for is `runner_pool_restricted`.